# Feature Clients in the Zoom Video SDK for Web

The partner-built Zoom plugin in the `anthropics/knowledge-work-plugins` repository includes a video-sdk skill with an API reference for the Zoom Video SDK for Web. That reference describes a hierarchy. The `ZoomVideo` module sits at the top, the singleton `VideoClient` sits beneath it, and Level 2 holds the Stream, for media operations, and the feature clients. There are six feature clients: `ChatClient`, `CommandChannel`, `RecordingClient`, `LiveTranscriptionClient`, `LiveStreamClient` and `SubsessionClient`. Their listed methods return `ExecutedResult`, with one exception, `SubsessionClient.getSubsessionList()`, which returns `Subsession[]`.

## Cloud recording

`RecordingClient` has four methods, none of which takes a parameter. `startCloudRecording()` begins a recording and is marked as a host action. The other three are `stopCloudRecording()`, `pauseCloudRecording()` and `resumeCloudRecording()`. Two events report on recording. `recording-change` signals that the recording state changed and carries `{state: RecordingStatus}`, while `individual-recording-change` carries `{state, userId?}`, in which the user ID is optional.

## Live streaming

With only two methods, `LiveStreamClient` is among the smallest clients. A stream begins with `startLiveStream(url, key)`, which takes a URL and a key, and it ends with `stopLiveStream()`.

## Subsessions

`SubsessionClient` lists five methods. Creating and opening are separate calls with different arguments: `createSubsessions(names)` takes names, and `openSubsessions(rooms)` takes rooms. `broadcast(message)` broadcasts a message, and `closeAllSubsessions()` closes them all. The fifth method, `getSubsessionList()`, gets the subsessions as an array.